Permitted reasons for Anthropic staff to look at customer content come from documents, not from a product setting. An organization that enables the human-access audit feature, Access Transparency, faces the same set of purposes it faced the day before. To find out what those purposes are, consult two things: the organization's own agreement with Anthropic and Anthropic's Usage Policies, published at https://www.anthropic.com/legal/aup.